**Does List External Storage in the Claude API return a plain JSON array? I'm writing the parser now.**

It returns an object, not a bare array. The response of `GET /v1/organizations/external_storage`, a beta endpoint, has two top-level fields:

- `data`: an array of `BetaExternalStorage` objects, one per External Storage, ordered newest first.
- `next_page`: a string or null. A string is an opaque cursor for the next page, which you pass back as `?page=`. Null means there are no more results.

Your parser should iterate over `data` and type `next_page` as nullable, because the last page carries null in that field.